Setup tokens for Claude Enterprise MCP tunnels carry the power to change a tunnel's certificate authorities (CAs): the holder can add one or revoke one. That power lasts until the token expires or someone revokes it. Revoke any setup token as soon as setup passes. The action belongs to an Owner, who finds it under **Setup tokens** on the tunnel's page.